Even in `bypassPermissions` mode, Claude Code can keep its `Write`, `Edit`, and `NotebookEdit` tools from touching paths outside the working directories, with an exception for certain files of its own. On v2.1.314 or later, add this to a settings file:

```json
{"permissions": {"blockWritesOutsideWorkingDirectories": true}}
```

This `permissions.blockWritesOutsideWorkingDirectories` key applies across all permission modes, but it leaves MCP tools, hook programs, and shell commands unrestricted. If you also need to control where shell commands write, turn on sandboxing.